**Q: I'm brand new to the Employment Legal plugin for Claude. How is it supposed to know where our staff are located, or when something should be escalated?**

It learns that through a skill named cold-start-interview, which is the setup step of the Employment Legal plugin. The skill works out two things: your jurisdictional footprint, meaning the places where you have employees, and your escalation rules. Its sources for these are your handbook and your termination memos. During the interview it asks which states and countries have employees, and it reads seed documents as part of the setup. If a single detail changes later, the plugin's customize skill can adjust it without a repeat of the whole cold-start interview.